**Requests that a hand-set `X-Api-Key` doesn't reach**

Setting `X-Api-Key` on the client is a way to keep a proxy working with the Anthropic SDK releases for Claude API version `2026-10-21`, but some requests ignore it. In TypeScript v1, `X-Api-Key` and `Authorization` entries in `defaultHeaders` stay out of requests made by the environment work poller and worker, since those are given a key of their own. Go leaves out a hand-set `X-Api-Key` for the same reason in `environments.WorkPoller` and `environments.EnvironmentWorker`. These TypeScript entries are an example:

```typescript
defaultHeaders: { "X-Api-Key": apiKey, Authorization: null }
```